**Briefing: thresholds and completeness in the corporate-legal practice profile**

*Subject.* The cold-start-interview skill, part of the corporate-legal plugin in Anthropic's claude-for-legal repository, interviews a lawyer and writes a practice profile to the plugin config. The skill gives Claude rules that keep the profile concrete and complete.

*Vague answers.* Claude is told not to write generic placeholders. A reply such as "standard materiality thresholds" calls for a follow-up asking what that means in numbers. The skill's stated reason is that "the practice profile is only useful if thresholds are actual thresholds."

*Thresholds that vary by deal.* A house number may not suit every transaction. The per-deal interview, started with the `--new-deal` flag, therefore asks whether any thresholds differ for the deal at hand. The skill illustrates the point by noting that a $50M deal may review smaller contracts than a $1B deal.

*The check before finishing.* Claude is instructed to re-read what it wrote and deal with three things:

- A section that still shows a placeholder because the answer was skipped or vague. Claude asks the question again.
- An active module, meaning a practice area that the user switched on, for which no seed document was provided. A seed document is a sample such as a diligence request list or a prior issues memo. Claude notes the gap and asks the user to supply one when it is available.
- The `*Active modules:*` line at the top of the plugin config. Claude updates it to list exactly which modules are on.